A 20% reduction on both input and output, measured against the $10 / $50 per million tokens of Claude Mythos 5.1, works out to $8 / $40. At that price a developer still gets always-on adaptive thinking, a Claude API effort default of `high`, 1M tokens of context, 128K of max output and knowledge that is reliable through June 2026, just as on the verification-gated Mythos 5.1. The model sold at these lower rates is Claude Fable 5.2.